An internal research tool lets analysts pick a model and a thoroughness setting from two independent menus before each job. The backend turns those choices into a per-session `model` override in Claude Managed Agents, which swaps the saved agent's model settings for that one session. Most combinations start normally, but some fail immediately with a 400 error.

One documented cause fits this symptom: in a per-session `model` override, an `effort` level that the chosen model doesn't support returns a 400. The level strings are `low`, `medium`, `high`, `xhigh` and `max`, but a correctly spelled level can still be unsupported by a given model.

The tool should catch the 400 and ask the analyst for another level. It can also offer a "model default" choice that leaves `effort` out of the override:

```json
{"id": "claude-opus-5-6"}
```

That session runs at the default effort level of `claude-opus-5-6`, and the level stored on the agent is not used.